**Two validation errors about registering hooks in a Claude Code mod**

The message `the event name passed to on() is not a string literal` appears when a Claude Code mod supplies an event name through a variable or loops over a list of names; write each name literally, like `'tool.call'`. The message `"on" is declared again (shadowed)` appears when code inside `register`, the function Claude Code calls as the mod loads, reuses that name for another variable or parameter. Both rules let static analysis find every hook registered with `on`. Mods call for Claude Code v2.1.287 or later.